Dmitri, a cloud administrator, holds AWS credentials (an access key, a secret and a session token) but no Anthropic API key. A developer has asked him to show a working call that drops a message into an agent conversation.

Claude Platform on AWS fits: its curl example for the beta Claude Managed Agents Send Events endpoint authenticates with AWS SigV4 request signing instead of an Anthropic key.

```bash
curl https://aws-external-anthropic.$AWS_REGION.api.aws/v1/sessions/$SESSION_ID/events \
    -H 'Content-Type: application/json' \
    -H 'anthropic-version: 2026-10-21' \
    -H 'anthropic-beta: managed-agents-2026-04-01' \
    --aws-sigv4 "aws:amz:$AWS_REGION:aws-external-anthropic" \
    --user "$AWS_ACCESS_KEY_ID:$AWS_SECRET_ACCESS_KEY" \
    -H "x-amz-security-token: $AWS_SESSION_TOKEN" \
    -H "anthropic-workspace-id: $ANTHROPIC_AWS_WORKSPACE_ID" \
    -d '{"events": [{"content": [{"text": "Where is my order #1234?", "type": "text"}], "type": "user.message"}]}'
```

Three lines handle identity. `--aws-sigv4` names the region and `aws-external-anthropic`, `--user` supplies the access key ID and secret joined by a colon, and the `x-amz-security-token` header carries the session token.